**A plan price mismatch routed by its core issue**

A customer who expects to pay $29.99 and finds $49.99 on a credit card raises a question that touches on account plans as well as payments. In one recorded run of a ticket routing demo, the selection step judged charges and payment processing to be the core issue and chose the "billing" route. The run is the second ticket shown in the routing example of the Claude Cookbook's "Basic workflows" recipe, published December 19, 2024. That Python example selects a team prompt from each ticket's content and demonstrates the concept rather than providing production code.